**Where does the client secret go for CLI login to self-hosted Claude Managed Agents? I can't find a field for it.**

There's no secret to store. The application that you register in your identity provider for terminal login is a native application, which providers also call a "public" one. It has no client secret, and it uses the authorization code grant with PKCE.

Register it with those two properties and the redirect URI `http://127.0.0.1/callback`, unless your provider needs a different URI. Microsoft Entra ID does, and so does any provider that requires a port in the URI.

On the server side, you add the application's client ID and the scopes to the issuer entry, and then restart your servers:

```yaml
login_client_id: 0oa1b2c3d4e5f6g7h8i9
login_scopes: [openid, cma-server.access]
```